To switch effort and add a tool without lowering the cache hit share, timing mattered in a long triage agent that Anthropic tested on Claude Sonnet 5 using the 5-minute prompt cache. Sessions that changed nothing read 91% of their prompt tokens from the cache. Editing mid-session dropped that figure to 85%. Editing on the request that set off the first compaction (a summarization of the context) gave 86%. Only one placement held cache reads at 91%: the first request after that compaction.